**Preventing new sessions from starting on a schedule after a pause**

New sessions can appear after you lift a pause on a self-hosted Claude Managed Agents agent even though no person or application asked for them at that moment. One source is the agent's scheduled deployments, which resume launching sessions. If some should stay quiet while you test a fix, for example, archive or pause those deployments ahead of unpausing the agent.